**The `directory_connector_id` path parameter**

`directory_connector_id` is the string path parameter in the Claude API's Deny Connector Request endpoint, `POST /v1/organizations/connector_requests/{directory_connector_id}/deny`. It holds the ID of the connector's listing in the connector directory and is prefixed `mcpd_`. The same ID appears as `directory_connector.id` on Connector Requests, which gather members' requests for a connector, and on Connector Request Blocks, which stop members from asking for one. The endpoint is in the beta Connectors API (header `anthropic-beta: ce-connectors-2026-09-16`), for Claude Enterprise organizations only, not Claude Platform (Claude Console) organizations or those with HIPAA readiness enabled.